Teachers using a lesson-planning app ask for a unit outline, read it, and then request changes over several turns. The developer has been stitching these turns together by hand and has no clean way to show progress while the work happens.

A Session in Claude Managed Agents covers this need. Reached at `/v1/sessions`, it is a stateful interaction with an agent, which suits work that continues across a teacher's requests. Starting one takes three inputs: the ID of an agent created beforehand at `/v1/agents`, an environment (the template that configures container provisioning), and the initial instructions, such as the subject and grade level of the unit. What comes back from a session is an event stream, and the app can read it to display activity. The agent must already exist, since the session only points to it by ID.